Hana designs mobile interfaces and uses Claude Code for prototypes. She would like to see the model name and a little gauge of how much context is used, but she has never written a shell script or edited a JSON settings file.

The `/statusline` command in Claude Code handles the setup. It configures the status line, the customizable bar at the bottom of the interface that shows a script's output. The command accepts a natural language description of what to display, so Hana types:

```text
/statusline show model name and context percentage with a progress bar
```

Claude Code then generates a script file in `~/.claude/`, where `~` is her home directory, and updates her settings automatically. During setup it may ask permission to edit files, and she approves those file edit prompts so that the setup can proceed.